A legal operations manager has been asked to outline what his company's rules on AI use might contain, and he is unsure which topics belong on the list. When he runs the policy-starter skill from the ai-governance-legal plugin in Anthropic's claude-for-legal repository, Claude is instructed to show him a checklist of ten possible sections for an AI usage policy before drafting anything:

1. Scope
2. Permitted and prohibited uses
3. Approval and review
4. Disclosure
5. Data handling
6. Training and certification
7. Incidents and reporting
8. Enforcement
9. Review cadence and ownership
10. Glossary

He chooses among them, and the draft contains only the sections he picked, in that order. The skill leaves the choice to him because it holds that a policy trying to cover everything covers nothing. The result is a draft for attorney review, not a finished policy.